**Decision guide: Amazon Bedrock or Microsoft Foundry (hosted on Azure) for resumable turns**

Suppose a product has accounts on both clouds and needs Resumable Messages, the Messages API beta that lets a long Claude response pause with a resumption token and finish in a later request. The model settles the choice.

**Either platform works** for six models: Claude Opus 5.5, Claude Opus 5, Claude Opus 4.8, Claude Sonnet 5.5, Claude Sonnet 5 and Claude Haiku 5.5.

**Choose Amazon Bedrock** for Claude Fable 5.1, Claude Fable 5, Claude Mythos 5.1 or Claude Mythos 5. These four plus the shared six make up Amazon Bedrock's ten models. Azure-hosted Foundry lists no Claude Fable or Claude Mythos model for the beta.

**Choose Microsoft Foundry (hosted on Azure)** for Claude Sonnet 5.6. It is the seventh and last model on that list, which is shorter than the list of any of the three AWS options. The short list still has this model, which Amazon Bedrock and Amazon Bedrock (bedrock-runtime) both lack.

**Choose neither** for Claude Opus 5.6. It is missing from Azure-hosted Foundry and from both Bedrock offerings. Claude Platform on AWS lists it, along with Claude Sonnet 5.6.

After picking Amazon Bedrock, check two limits:

* The beta isn't available in AWS GovCloud. Switching to Amazon Bedrock (bedrock-runtime) doesn't help, because the exclusion covers it too.
* The rule that allows InvokeModel and excludes Converse is noted for Amazon Bedrock (bedrock-runtime). It becomes relevant if the workload ends up on that offering, which has its own model list.